The cold-start-interview skill in Anthropic's `product-legal` plugin (claude-for-legal repository) tells Claude to verify legal facts that users state during setup. When an answer includes a rule citation, statute number, case name, deadline, threshold, jurisdiction or registration number that Claude can sanity-check, the check comes before the fact is written into the configuration. Conflicts are surfaced with the tag `[premise flagged — verify]` and a request to confirm. The skill's reason is that a wrong fact written into CLAUDE.md propagates into every future output.